**Q: I manage Claude Desktop on 3P for our team. I set `artifactsEnabled` to true, but nobody can create a slide deck. What am I missing?**

`artifactsEnabled` only covers half of it. This boolean managed-configuration key, shown in the app as "Allow Artifacts" and available since version 4.16336.0, lets users open and change designs and slide decks. Making new ones takes a second switch. Turn on Design (`artifactsDesignEnabled`) for new designs, Slides (`artifactsSlidesEnabled`) for new decks, or both. For a team that should build decks and designs from scratch, set all three:

```json
{
  "artifactsEnabled": true,
  "artifactsDesignEnabled": true,
  "artifactsSlidesEnabled": true
}
```

If you want only decks, keep `artifactsEnabled` and `artifactsSlidesEnabled` on.